**Nothing happened after editing a message to add `@Claude`**

You sent a Slack message, went back to edit in a mention of Claude, and got no reaction. Posting a fresh message with `@Claude` in it from the start solves the problem. The silence follows from how Claude Tag, Claude's app for Slack, detects requests: a mention registers only when it arrives in a newly sent message, and a mention inserted later through editing is not picked up.